**Decision guide: Claude, CI or a human?**

Anthropic's data team, writing in June 2026 about self-service analytics with Claude, identified poor or stale documentation as the failure common to all four of the reference surfaces its agents consult: the semantic layer, lineage, the query corpus and business context. Its practices indicate who should handle which job.

**Drafting documentation goes to Claude.** The team finds Claude exceptionally useful for drafting column descriptions, proposing metric docs from query patterns and flagging undocumented models in CI. Curation and ownership stay with humans.

**Defining a metric goes to a person.** When the team had an LLM auto-generate metric definitions from raw tables and query logs, the plausible-looking results carried the same ambiguities it was trying to eliminate. They scored net-negative on evals against a smaller layer curated by humans. Claude can generate the documentation, and a human owns the definition.

**Catching breakage goes to CI.** Anthropic keeps nearly all data code in a single repo: modeling, semantic layer, reference docs and canonical dashboard definitions. This colocation is its main defense against constantly changing models and business logic. CI flags a modeling change that would break a downstream dashboard or invalidate a documented metric, and the same PR carries the fix.

**Holding the standard takes three mechanisms together.** Tooling structurally routes the agent to canonical models and metric definitions first, CI fails changes that bypass them, and a mandate has downstream teams build on the governed layer or explain why not. Unenforced governance, the team found, soon decays back to multiple candidates for one concept.

**Maintaining metadata gets the same rigor as the transformations.** The team treats it as a first-class product, covering column and table descriptions, canonical metric definitions, grain documentation, valid value ranges, lineage, ownership and model tiering.